Picture an agent on the Claude API migrating a large codebase, told at the start not to touch the payments folder because another team owns it. When Claude decides to save that rule, the last part of its response looks like this:

```json
{
  "type": "tool_use",
  "id": "toolu_01C4D5E6F7G8H9I0J1K2L3M4",
  "name": "memory",
  "input": {
    "command": "create",
    "path": "/memories/rules.md",
    "file_text": "Leave the payments folder alone. Another team owns it.\n"
  }
}
```

Here `path` labels the note and `file_text` carries its content, which your code then stores. This `tool_use` block is a memory tool call with the `create` command.